An onboarding tool cannot hand a new hire access to a colleague's member-owned plugin through the Claude Enterprise Plugins API, and an offboarding tool cannot take that access back, since the API has no write operation for this. It can only report the existing grants. Even then, a grant in the report may be inactive, because it works only while the organization has that kind of sharing turned on in claude.ai. These read-only grants are called shares, and the API returns them as `plugin_share` objects.